**Flashcards: Claude Messages API streaming**

**Front:** A stream from Claude Opus 4.5 breaks in the middle of text. Where does the partial response go in the continuation request?
**Back:** At the beginning of a new assistant message. That placement applies to Claude 4.5 and earlier.

**Front:** The same break happens with Claude Sonnet 5. Where does the partial response go?
**Back:** In a user message that instructs the model to continue from where it left off. Claude 4.6 and later models take this form. For either generation, a stream with structured outputs or strict tools is discarded and re-sent instead of continued.

**Front:** Give a sample continuation prompt for Claude 4.6 and later.
**Back:** `Your previous response was interrupted and ended with [previous_response]. Continue from where you left off.` Replace `[previous_response]` with the content saved before the error.

**Front:** Which Claude models can stream messages?
**Back:** Every model.

**Front:** Name the platforms where Messages API streaming is available.
**Back:** The Claude API, Amazon Bedrock, Amazon Bedrock (`bedrock-runtime`), Claude Platform on AWS, Claude Models on Google Cloud (Anthropic managed), Claude Models on Google Cloud (Google managed) and Microsoft Foundry.

**Front:** Which of those differs in how it streams?
**Back:** Amazon Bedrock's `bedrock-runtime` endpoint. Streaming is available there, but not as plain server-sent events.

**Front:** Which two events carry streamed thinking output?
**Back:** `thinking_delta` and `signature_delta`.

**Front:** You have a large volume of requests and no one needs the answers in real time. Which Claude Platform feature fits?
**Back:** Batch processing, which handles the requests asynchronously.